**Should `ANTHROPIC_IDENTITY_TOKEN_FILE` contain the JWT itself?**

*I was about to read the token at startup and export its contents in my EKS container.*

It holds a path. For Workload Identity Federation to the Claude API, the variable points to the projected token file, and the Anthropic SDK gets its identity token from that file. The Pod spec sets it next to the IDs for the exchange:

```yaml
env:
  - name: ANTHROPIC_IDENTITY_TOKEN_FILE
    value: /var/run/secrets/anthropic.com/token
  - name: ANTHROPIC_FEDERATION_RULE_ID
    value: fdrl_...
  - name: ANTHROPIC_ORGANIZATION_ID
    value: 00000000-0000-0000-0000-000000000000
  - name: ANTHROPIC_SERVICE_ACCOUNT_ID
    value: svac_...
  - name: ANTHROPIC_WORKSPACE_ID
    value: wrkspc_...
```

The rule ID starts with `fdrl_`, the organization ID is a UUID, and the service account ID starts with `svac_`. `ANTHROPIC_WORKSPACE_ID`, prefixed `wrkspc_`, is required when the federation rule covers multiple workspaces.